# Briefing: Whole Buffers and Separate Planes in the Zoom Video SDK for Linux

**Summary.** In the Zoom Video SDK for Linux, as documented in the Zoom plugin's Linux API reference (anthropics/knowledge-work-plugins), a frame can be handled as one buffer or as separate Y, U and V planes, both when reading and when sending.

**Reading.** `YUVRawDataI420`, the class for raw I420 data, returns the full YUV buffer from `GetBuffer()`, accompanied by `GetBufferLen()`. The individual planes come from `GetYBuffer()`, `GetUBuffer()` and `GetVBuffer()`. `GetAlphaBuffer()` covers the optional alpha channel.

**Sending video.** `IZoomVideoSDKVideoSender` has two `sendVideoFrame` overloads, and both include `rotation`:

```cpp
virtual ZoomVideoSDKErrors sendVideoFrame(char* frameBuffer,
    int width, int height, int frameLength, int rotation) = 0;
virtual ZoomVideoSDKErrors sendVideoFrame(char* yBuffer, char* uBuffer, char* vBuffer,
    int width, int height, int frameLength, int rotation) = 0;
```

**Sending shared content.** `IZoomVideoSDKShareSource` injects shared content. It receives an `IZoomVideoSDKShareSender* pSender` in `onShareSendStarted`, and its only other callback is `onShareSendStopped()`. Here the overloads are uneven, because the single-buffer form has no `rotation` parameter:

```cpp
virtual ZoomVideoSDKErrors sendShareFrame(char* frameBuffer,
    int width, int height, int frameLength) = 0;
virtual ZoomVideoSDKErrors sendShareFrame(char* yBuffer, char* uBuffer, char* vBuffer,
    int width, int height, int frameLength, int rotation) = 0;
```

**Related error codes.** The return type, `ZoomVideoSDKErrors`, has five share errors, each prefixed with `ZoomVideoSDKErrors_`: `Session_Share_Error` (6001), `Session_Share_Module_Not_Ready` (6002), `Session_Share_You_Are_Not_Sharing` (6003), `Session_Share_Type_Is_Not_Support` (6004) and `Session_Share_Internal_Error` (6005). After them, the enum ends with `Dont_Support_Multi_Stream_Video_User` (7001).